A greenhouse-robotics startup has one agent doing too much: reading sensor logs, drafting firmware patches and writing grower reports. The team wants to divide the work among cooperating agents, keep notes between jobs, and perhaps run everything on machines in its own lab next to the test rigs.

Claude Managed Agents on Claude Models on Google Cloud (Anthropic managed) has a beta feature for each goal:

- Multiagent orchestration, with dynamic workflows and session threads, for dividing the work.
- Memory stores, for the notes.
- Cloud sandboxes or self-hosted sandboxes, for where the work runs.

The lab idea points to self-hosted sandboxes, and those come with a caveat on this offering. Its "Features not supported" list has entries on memory stores and on workers that are relevant to self-hosted sandboxes. Because the startup wants both memory stores and its own machines, it should read those entries before fixing the design.